**Claude Sonnet 4.6 and non-default sampling values after an API upgrade**

Claude Sonnet 4.6 is an example of a model that accepts sampling values other than the defaults. Under Claude API version `2023-06-01`, a request could lower `temperature` to get more consistent output from it. Version `2026-10-21` rejects that parameter, so the effect is lost, and no other setting takes its place. Two options exist for a request that depends on a non-default value: stop sending the parameter, or keep that request on `2023-06-01`.